Claude in Microsoft Foundry reached general availability, according to an entry in Anthropic's changelog titled "Claude in Microsoft Foundry is now generally available." The generally available offering is hosted on Azure, so Claude models run there with Azure authentication, billing, and governance. The changelog filed the announcement under the API account type.